# Worked example: sending Claude Desktop reply ratings to your collector

An administrator wants to see how people rate Claude's replies in the Claude tab of Claude Desktop, using the organization's own telemetry collector. Three managed settings with `otlp` names or paths are relevant.

**The log level.** Claude Desktop v20.3155.1 (2026-12-24) tied ratings to `otlpDesktopLogLevel`. Every level except `off` began to also let people rate replies in the Claude tab, so the administrator picks any level other than `off`.

**What arrives.** Each rating reaches the collector along with what the person typed. The `otlpContentCapture` setting does not alter this; the typed text is sent whatever that setting says. The administrator should expect this text in the collector's data.

**The Rate chats key.** Five days later, v20.10192.0 (2026-12-29) added a boolean labeled Rate chats, one of seven keys new in that release. Its MDM name for plist or registry deployment is `rateChatsEnabled`, and for local-file or bootstrap configuration it sits under `otlp`:

```json
{
  "otlp": {
    "rateChatsEnabled": true
  }
}
```

**Resource attributes.** The same v20.10192.0 release relaxed the values of `otlpResourceAttributes`. They could now be numbers, `true`, or `false` with no quotation marks, so a value such as 12 can be written as a bare number on that version and later.